**Q: A colleague told me that the Linkly connector can only list custom domains, so Claude can't add or remove one. Is that true?**

Your colleague is mistaken. The Linkly connector for Claude includes four tools for custom domains, and listing is just one of them. The tools are `create_domain`, `delete_domain`, `list_domains` and `update_domain_favicon`. Their names cover creating a domain, deleting a domain, listing domains, and updating a domain's favicon, which is the small icon associated with a site. Managing custom domains is one of the capabilities that the Claude marketplace listing gives for Linkly, a link-management and analytics platform, and it applies within the user's authenticated Linkly workspace.